**Q: What did the starting point cost in Anthropic's cost-optimization cookbook, before any tuning?**

In the saved run of the Claude Cookbook notebook "Cost Optimization on the Claude API" (published August 9, 2026), the baseline was an insurance-claims agent running on Opus at high effort with no prompt caching. The notebook labels that uncached state "cold," meaning tokens are reprocessed on later turns instead of reused.

That baseline passed all 10 of the 10 eval claims, made 36 requests, and cost $0.2906 per task, which works out to $2,906 per 10,000 tasks. It rests on a single trial. Agent loops are nondeterministic, so rerunning the notebook yourself may produce different numbers.